**GitHub and Packagist addresses of the Anthropic PHP SDK**

`https://github.com/anthropics/anthropic-sdk-php` and `https://packagist.org/packages/anthropic-ai/sdk` are the two addresses for the Anthropic PHP SDK, the library that gives PHP 8.1.0+ applications access to the Claude API. The first is the GitHub repository holding the source code. The second is the Packagist page of the package `anthropic-ai/sdk`. Note the different owner names in the paths: `anthropics` on GitHub and `anthropic-ai` on Packagist.